**Planning downtime around transcript capture**

An animation studio on Claude Enterprise collects the transcripts of sessions its pipeline engineers run locally with Claude, and uses them to write internal how-to guides. A developer proposes switching collection off during a tooling migration and pulling the skipped conversations afterward.

The second half of that plan won't work. For Claude Enterprise organizations, the content of local session transcripts isn't captured while the Compliance API is turned off. Turning the **Compliance API** toggle back on restarts capture from that point only, and transcripts that were never captured can't be recovered later.

If the studio wants guides based on the migration work, the Compliance API has to stay on throughout. The developer can then list sessions and retrieve their transcripts with a Compliance Access Key, created in claude.ai, that carries the `read:compliance_user_data` scope.